# How to Rename an External Storage with curl

The Claude API's Update External Storage endpoint (beta) changes the display name of an External Storage, a bucket in your organization's own cloud account. These steps call `api.anthropic.com` directly.

**1. Choose the name.** The request body has a single parameter, `display_name`, a human-friendly label. It accepts a string from 1 to 255 characters long, or null.

**2. Set the headers.** The endpoint takes `anthropic-beta`, an array of beta names, and an optional `anthropic-version`. The request below uses `efs-2026-10-01` for the first and `2026-10-21` for the second.

**3. Send the request**, replacing `x` with the name you chose:

```bash
curl https://api.anthropic.com/v1/organizations/external_storage/$EXTERNAL_STORAGE_ID \
    -H 'Content-Type: application/json' \
    -H 'anthropic-version: 2026-10-21' \
    -H 'anthropic-beta: efs-2026-10-01' \
    -H "Authorization: Bearer $ANTHROPIC_API_KEY" \
    -d '{
          "display_name": "x"
        }'
```

**4. Read the result.** The endpoint answers with a `BetaExternalStorage` object. This example 200 response shows its shape for an AWS bucket:

```json
{
  "id": "estrg_01SDCCSbTxrXDpWc1phhtcfK",
  "created_at": "2024-10-30T23:58:27.427722Z",
  "display_name": "display_name",
  "provider_config": {
    "account_id": "111122223333",
    "bucket_name": "acme-safety-retention",
    "region": "us-east-1",
    "type": "aws"
  },
  "setup_template_version": "2",
  "status": {
    "type": "pending_configuration"
  },
  "type": "external_storage",
  "updated_at": "2024-10-30T23:58:27.427722Z",
  "user_profile_id": "uprof_01SDCCSbTxrXDpWc1phhtcfK"
}
```

Look at `display_name` for the name. To confirm which bucket you renamed, check `provider_config`, which in this example holds the `account_id`, the `bucket_name`, the `region` (`us-east-1`) and a `type` of `"aws"`.